`UnwrapWebhookParams.builder()` is given two values when a Claude Managed Agents (beta) webhook is verified in the Anthropic Java SDK. `.body(...)` receives the request body exactly as it arrived, never a re-serialized copy. `.headers(...)` receives a `Headers` object, which `putAll` fills from a `Map<String, List<String>>`. The built params go to `client.beta().webhooks().unwrap(...)`.

```java
import com.anthropic.core.UnwrapWebhookParams;
import com.anthropic.core.http.Headers;

var webhookEvent = client.beta().webhooks().unwrap(UnwrapWebhookParams.builder()
    .body(rawBody) // as received
    .headers(Headers.builder().putAll(requestHeaders).build()) // Map<String, List<String>>
    .build());
```